Raúl's home-built tool server answers with a bare `500` whenever an incoming header disagrees with the JSON body, and client authors keep asking him what went wrong.

His server speaks the Model Context Protocol (MCP) Streamable HTTP transport, revision 2026-07-28, which fixes the reply for this case. On a header validation failure, the server MUST send HTTP status `400 Bad Request`, and it MUST also include a JSON-RPC error response with code `-32020`, named `HeaderMismatch`. That code says the HTTP headers don't match the values in the request body, or that required headers are missing or malformed. Raúl doesn't need to pick a number of his own: `-32020` is allocated from the sub-range that the MCP specification reserves for protocol-defined errors. He replaces the `500` with both parts, the `400` status and the error body.